**Q: Suppose an org has Zero Data Retention on Claude Platform on AWS but isn't approved to run Claude Opus 5.6 under it. What are its options?**

Claude Opus 5.6 is a Covered Model, and Covered Models require 30-day data retention unless the organization qualifies to use them under Zero Data Retention (ZDR). An organization that doesn't qualify has two paths. It can leave the workloads that need ZDR on a model that doesn't carry the 30-day retention requirement, or it can look at the other ways to use a Covered Model that Anthropic describes.

If the organization's status hasn't been confirmed yet, the first step is to ask its Anthropic account representative whether it qualifies.